**Restoring mandatory single sign-on once Claude's new IdP is connected**

Mandatory single sign-on (SSO) does not return by itself when a Claude or Claude Console organization connects a new identity provider (IdP). If the organization enforced SSO before the migration, an administrator has to restore that enforcement manually, and the right time is after testing the new connection. Until then people can sign in via email link. The setting to turn back on is Require SSO.